**What happens just before rendering on the Word path of `k12-lesson-plan-creation`?**

By that point `lesson.json`, the file the documents are rendered from, has already been written in the skill's step 5a. Before rendering it to Word files, the `k12-lesson-plan-creation` skill in anthropics/k12-teacher-skills tells Claude to read the "Word path only" part of `references/lesson-json.md` and to adjust `lesson.json` if needed. That part explains how the renderer reads headings, labels, blocks, print-safety and `theme`. The page-layout skeletons in the subject file apply on the Word path as written.